An astronomy club's observing planner already has tonight's moon data stored locally, and its developer would rather write that tool result by hand than let the lookup run again. Giving up the SDK's loop seems like the only way, but the tool runner (beta) allows it. By default this helper manages conversation state: after each tool-call turn, it appends the assistant message and tool results to its own history.

You take over message history by modifying the runner's messages from inside the loop body. Three goals call for it: retrying a turn by discarding the response and resending, injecting a follow-up message, or building the tool result yourself. The method differs by SDK. With `claude-opus-5-6` in Python, call `append_messages()`; in TypeScript, call `pushMessages()` or `setMessagesParams()`. The runner then skips its automatic append for that iteration.